**I mostly use the Claude Desktop app, sometimes over SSH. Can I hand one of those coding sessions off to my browser without touching the CLI?**

Yes. Claude Code's Remote Control can be started from the Desktop app's Code tab, in either a local session or an SSH session. Enter the command in the prompt box:

```text
/remote-control
```

The short form `/rc` does the same thing. Once the session connects, open claude.ai/code and look for it in the session list. When you're finished working remotely, run `/remote-control` a second time to disconnect. You'll need a Pro, Max, Ultra, Team, or Enterprise plan, and on Team and Enterprise an Owner must have enabled the Remote Control toggle in the Claude Code admin settings.